Léa maintains the cookie settings for a home appliance brand's website. A colleague has handed her the name of an unfamiliar marketing tool, and she wants to learn what it is before adjusting the site's cookie rules in Eulerian.

The Eulerian Marketing Platform MCP includes a feature area for this work, called Consent & Cookie Management (CMP). The integration connects Claude directly to a Eulerian Technologies account. Its Claude marketplace listing states that Claude can configure cookie consent rules, TCF v2 vendors and consent categories, and can query the Cookiepedia database for vendor and tool information. Léa can first ask Claude to look up the tool or its vendor in Cookiepedia, then ask in plain English for changes to the consent rules, the TCF v2 vendors or the consent categories.